A product director at a mid-sized software company is deciding which model vendor to add, and he asks what criteria a larger platform applied when making the same choice.

Anthropic's case study on Zoom states Zoom's reasons. Zoom chose to integrate Claude because of its accuracy, quality and safety features, which align with Zoom's commitment to responsible AI. The case study adds that Anthropic's focus on safety and human-driven development resonated with Zoom's own approach to responsible AI, and that Claude's capabilities let Zoom develop new AI features quickly without compromising quality or security. The director should read these as the account Anthropic published. Claude was added to Zoom AI Companion, Zoom's AI assistant, alongside other third-party models.